**Can a Claude Managed Agents sandbox with limited networking still install packages?**

*I'd like restricted network access for my agent's sandbox, but I was told `limited` means it can't download dependencies. True?*

It depends on one setting. In a Claude Managed Agents (beta) environment, the resource that defines the agent's sandbox, `limited` networking can be paired with `allow_package_managers` set to true. Code running in the sandbox can then reach public package registries and code hosts. The Python SDK call looks like this:

```python
from anthropic import Anthropic

client = Anthropic()

environment = client.beta.environments.create(
    name="quickstart-env",
    config={
        "type": "cloud",
        "networking": {"type": "limited", "allow_package_managers": True},
    },
)
```

The web tools are a separate matter. This environment lists no `allowed_hosts`, so web search and web fetch would return no search results or pages even with package managers allowed.